Delight.ai's regression testing tool is an internal tool built with Claude Code. An engineer gives it a user persona and a scenario to test, and it automatically generates conversations and runs them at scale. Clara Park of Sendbird's AI/ML team said the tool is used to validate every customer's AI agent before it goes into production. After that validation, the customer's own QA team runs through it and gives the go-ahead to ship.